**Decisive experiments in months 0-6**

Months 0-6 of a revised research timeline are for early go/no-go experiments, the tests that show whether to continue, and blocks for months 6-12, 12-18 and 18+ follow. Alongside that schedule sit contingency plans in case assumptions fail and an entry for each of the three leading high-risk assumptions. Every entry records the present risk level and timeline, the reason for the risk, a strategy to mitigate it and its go/no-go experiment. This is the Risk Mitigation Plan, the second page of the Risk Assessment Document in the risk assessment skill of Anthropic's Bio-Research plugin.